**OAuth redirect error in a Zoom app**

An OAuth redirect error is one of the common setup issues listed in the Zoom plugin's team-chat environment setup guide (anthropics/knowledge-work-plugins). The guide gives its cause as the redirect URL not being in the allow list. The solution is to add the full redirect URL to the app's OAuth allow lists, which hold the URLs that Zoom should accept as valid OAuth redirects.